**How does a deployment file point at a memory store and still set `access`?**

*I thought a path could only replace a plain ID string.*

In an `ant apply` project (`ant` CLI), a relative path works inside an object too, and the other keys are kept. This is frontmatter from `deployments/nightly.md`:

```yaml
agent: ../agents/reviewer.md
environment_id: ../environments/cloud.yaml
resources:
  - path: ../memory_stores/review-notes.yaml
    access: read_write
```

`ant apply` fills in the real IDs and preserves `access: read_write`. For an agent that these files don't manage, write its `agent_...` ID in place of the path.

Agent and skill references are pinned to the version that was just applied. After you edit `reviewer.md` or a skill, a single run updates that resource and everything that references it, this deployment included.